# Planning note: budgeting blocks per turn for Claude prompt caching

An application that appends to a conversation and sets `cache_control` on the final block of every Claude API request should estimate how many positions a turn adds. Each marked block, called a breakpoint, looks back through a window of 20 positions for an entry that an earlier request wrote.

**A small turn fits.** The opening request has 10 blocks and no prior entries, so it writes at block 10. The second has 15. Block 15 has no entry yet, the lookback lands on block 10, and just blocks 11 through 15 are processed fresh before a new entry is written at block 15.

**Parallel tools are cheap in positions.** On the Claude API, consecutive `tool_use` blocks are counted as one position, and consecutive `tool_result` blocks are counted as one too. Twelve back-to-back calls and their twelve back-to-back results consume two positions, so parallelism alone does not displace the previous entry.

**A large turn needs another marker.** Suppose the third request reaches 35 positions. Its final breakpoint cannot see block 15. A second `cache_control` at block 15 opens an independent 20-block window, which finds the entry from the second request. The lookback discovers only entries that already exist, so a helper breakpoint should sit near the relevant position from the start, letting a write accumulate ahead of need.

**Allocating the slots.** Up to 4 breakpoints are available. Sensible uses are:

- guaranteeing a hit once the conversation moves 20 or more blocks past the last write;
- separating sections that change at different frequencies, for instance tools that rarely change and context that updates daily;
- controlling precisely what gets cached.